**Q: Telling the model to "be brief" sounds trivial. Surely it only trims a second or two of visible text and leaves the thinking alone?**

A measurement showed much more. The Claude Cookbook "Latency Optimization on the Claude API" (November 2026) had the model decide the same insurance claim two ways: as a free-form write-up, and in exactly two lines, a decision and a one-sentence reason. The two-line request cut the time from 46.4 seconds to 4.9 seconds, 41.5 seconds sooner, and output tokens fell from 4,913 to 433.

Thinking shrank as well, from 2,083 tokens to 296, which showed that a shorter requested answer means shorter reasoning. Latency changes with service conditions, so your own timings may differ.